**Architecture decision: use Anthropic's SDKs for Spend Limits API calls**

*Context.* Several teams at our Claude Enterprise organization want to call the Spend Limits API, which manages members' spend limits, and they write in different languages. One proposal was a shared HTTP wrapper written in house.

*Decision.* Each team uses the Anthropic SDK for its own language, and shell scripts use the `ant` CLI. The endpoints sit under these namespaces:

| Client | Namespace |
| --- | --- |
| TypeScript | `client.beta.organization.spendLimits` |
| Python | `client.beta.organization.spend_limits` |
| Go and C# | `client.Beta.Organization.SpendLimits` |
| Java | `client.beta().organization().spendLimits()` |
| Rust | `client.beta().organization().spend_limits()` |
| PHP | `$client->beta->organization->spendLimits` |
| `ant` CLI | `ant beta:organization:spend-limits` |

*Reasons.* A hand-built cURL request has to carry two headers: `x-api-key` with the Enterprise Admin API key, and `anthropic-version`. The SDK and the CLI add `anthropic-version` themselves. They also fetch further pages while the caller goes through the results, which our wrapper would have had to implement.

*Consequences.* Reviewers must read `limit` as a page size, not a total. In Python, a loop over `client.beta.organization.spend_limits.effective.list(limit=20)` continues past the twentieth member, so a job that wants only a sample must stop the loop itself.

Teams follow Anthropic's SDK and CLI examples and supply the Admin API key through the `ANTHROPIC_API_KEY` environment variable. The key is requested from the organization's primary owner, who creates it in claude.ai and selects its scopes. A request should state whether the tool calls `GET` endpoints, which need `read:spend_limits`, or `POST` and `DELETE` endpoints, which need `write:spend_limits`.